Kwame's coding assistant for a game studio routes each request from Claude to a handler. The handler for file edits never fires, and he finds that his router is matching on the tool's dated version string.

The string to match is the tool's name. For the `text_editor_20250429` text editor tool in Claude's beta Messages API, `name` is `"str_replace_based_edit_tool"`. That value is how the model calls the tool, and it is what identifies the tool in `tool_use` blocks, the content blocks that carry tool calls. The JSON definition shows the two strings side by side:

```json
{
  "type": "text_editor_20250429",
  "name": "str_replace_based_edit_tool"
}
```

Here `type` holds the version, `text_editor_20250429`, while `name` holds the identifier used in calls. Kwame registers his file-edit handler under `str_replace_based_edit_tool`, so that `tool_use` blocks with that name reach it.